"You can now share plugins" is an entry in the Claude changelog in which Anthropic announced plugin sharing. According to the entry, a user on a Claude Team or Enterprise plan can share a plugin with specific people in the same organization, and the process works the way skill sharing does. One condition applies to the plugin itself: it has to be one that the user uploaded or created.